Before showing a file's details panel, a translation agency's project portal downloads the entire document from Claude Platform and then discards the contents. The developer only wants information about the file, and already holds its ID.

The Files API has a separate operation for that. Get Metadata is `GET /v1/files/{id}`, with the file's ID in the path. In the TypeScript SDK it is a method in the beta namespace:

```ts
const metadata = await client.beta.files.retrieveMetadata(id);
```

The path differs from Download by one segment. `GET /v1/files/{id}/content`, or `client.beta.files.download(id)`, fetches the contents, while the shorter path describes the file. The HTTP method matters as well, since `DELETE /v1/files/{id}` removes the file. The portal can call `retrieveMetadata` for the panel and keep `download` for the moment a project manager opens a translation that a Claude Managed Agents session wrote to `/mnt/session/outputs/`.